A Java developer at a small software company receives a ticket: the team plan of their product should allow more members per account, and the monthly allowance for exports must change too. He wonders whether the Pmitz plugin for Claude is only for setting up plans from scratch, or whether it also fits edits like these.

It fits both. The plugin, listed in the Claude Marketplace, includes an item named `pmitz` that implements subscription plans, feature access and usage limits in an application with Pmitz. Its description says to use it "when adding or changing plan entitlements, quotas, seat limits or usage tracking". Raising the number of members is a change to a seat limit, and the export allowance is a quota, so both halves of his ticket match. The description also names embedded Java among the settings where `pmitz` is meant to be used.